**Q: Claude is finally answering my test questions well in Cowork. How do I save this so I don't rebuild it every time?**

Turn the work into a skill, a saved version of what you set up with Claude, under a name you choose. Once Claude handles your three test questions well (a how-to, an ownership lookup and a metric why), tell it in the same Claude Cowork task what to call the skill:

```
Make what we've done in this task so far into a skill called /ask-the-company.
```

Then review the skill, and save it if Claude hasn't already done so. The review and save step is yours to check, so confirm it before you rely on /ask-the-company or share it with teammates.